# What Claude Drafts and What Stays With the Owner

Several rules in the inbox-manager skill, part of Anthropic's Small Business plugin, separate what Claude may put in an email reply from what it must leave out. The replies are sent under the business owner's name.

| Situation | Claude is told to | Claude is told not to |
|---|---|---|
| A price, date, quantity or lead time is missing from the thread | Leave it for the owner, or write direction instead of a figure | Write a number the owner has not already given |
| No prior thread exists | Leave shared history out | Write "great to hear from you again" |
| Nothing says how an install went | Leave the outcome unstated | Write "hope the install went well" |
| Scheduling, calendar connected | Propose real times from the live calendar | Make up slots |
| Scheduling, no calendar connected | Ask for the other person's availability | Make up slots |
| An unhappy customer | Draft the acknowledgement and get it to the owner fast | Draft the fix or an offer |

The skill gives reasons for the last rows. An offered slot that proves to be taken means a second exchange and an apology. A complaint raises questions of compensation and blame, and those decisions belong to the owner.

Its sample acknowledgement, from an owner named Ray, commits to a call and offers no compensation:

```
Hi Marisol,
Sorry — that shouldn't still be cycling after we were out. I'm looking at it
now and I'll call you today.
Thanks, Ray
```

After drafting, Claude is to flag the email in "needs you" so that Ray actually makes the call.